A Claude Sonnet 5.5 application in Microsoft Foundry needs the Files API, which is available for deployments Hosted on Anthropic and unsupported for deployments Hosted on Azure. The team adds a second deployment that uses the Anthropic-hosted version of the model and sends that deployment's name in `model`. The Azure-hosted deployment is removed only after requests have shifted across. This sequence is the migration between hosting options, and it works the same way in the opposite direction.

```python
from anthropic import AnthropicFoundry
from azure.identity import DefaultAzureCredential, get_bearer_token_provider

token_provider = get_bearer_token_provider(
    DefaultAzureCredential(), "https://ai.azure.com/.default"
)

client = AnthropicFoundry(
    resource="example-resource",
    azure_ad_token_provider=token_provider,
)

message = client.messages.create(
    model="sonnet-anthropic-hosted",  # name of the new deployment
    max_tokens=1024,
    messages=[{"role": "user", "content": "Hello!"}],
)
```